A gym owner wants to try out a new way of collecting signatures on membership agreements. His plan is to pick a few members' phone numbers and send a sample document just to see what happens. He also asks what login the connection needs.

Both points matter with RIA Sign, the Claude marketplace plugin for electronic document signing via WhatsApp. The plugin authenticates with OAuth, an authorization standard, using the user's RIA Sign account, so the owner needs such an account to connect. The second point is a warning: sending a document dispatches real WhatsApp messages to the signers. His sample would reach those members' phones as an actual signature request. He should therefore check the document and the list of signers before sending anything.